**Decision guide: does "AI Fluency for Creative Work" fit your need?**

"AI Fluency for Creative Work" is a Claude Academy course for creators. The situations below show how it lines up with different needs.

**You want a reasoned way to decide about AI in your practice.** The course fits directly. It supplies analytical tools meant to make a creator's decisions about AI use informed and intentional.

**A particular worry about AI brought you here.** Compare it with the five concerns that the course is built to help creators navigate: authenticity anxiety, dependence, settling for good enough, slop fatigue and guilt by association, and the feeling that "What I do is worthless."

**You suspect that you will decide against AI.** The course allows for that result. It regards "no AI" as a legitimate place to finish, provided that you got there through analysis and did not fall into it as a default.

**You expect to bring AI into your work.** "AI integration" has equal standing as an outcome, under the same condition that analysis produced it.

**You are still unsure.** Try the opening lesson, "Welcome to AI Fluency for Creative Work," which includes a 5-minute video. By its end you should understand who the course is for and what it will and won't do, recognize the central stance of beginning without AI, and be able to name the concerns that the course addresses.